A university IT administrator inherited a script that reports on Claude usage. The previous owner pasted the secret key directly into the file, and she wants it out of the code before sharing the script with colleagues.

The Claude Compliance API's example request for `GET /v1/compliance/apps/sessions/local`, the List local sessions endpoint, already follows the pattern she needs. It reads the compliance API key from an environment variable named `ANTHROPIC_COMPLIANCE_API_KEY` and sends it in an `Authorization` header with the `Bearer` scheme:

```bash
curl https://api.anthropic.com/v1/compliance/apps/sessions/local \
    -H 'anthropic-version: 2026-10-21' \
    -H "Authorization: Bearer $ANTHROPIC_COMPLIANCE_API_KEY"
```

She sets the variable on the machine that runs the script, and the file itself keeps only the variable's name. The key also sets the scope of the answer, since the endpoint lists sessions across the organizations that key may read.